A city planner hands Claude a long paragraph on bus route changes that will not fit in its box on the slide. Making the letters ever smaller looks like the easy fix, but the pptx skill in Anthropic's anthropics/skills GitHub repository, Claude's instructions for PowerPoint files, sets a limit.

Text must never be cut off or spill past its shape. The remedies are to reduce the font size, split the content across slides, or enlarge the container. In a deck Claude creates, however, text should not shrink below 14pt for body text or 10pt for captions. Once that floor is reached, Claude is to cut words, enlarge the container or split the slide.

The rule differs if the planner supplies an existing deck or template to edit. In that case Claude matches the sizes that deck already uses.